An IT administrator wants a script that sets the worldwide dial-in link for Zoom users and occasionally changes a related account-wide setting. She has to choose among three permissions in the TSP category of Zoom's classic OAuth scopes, as listed in `classic-scopes.md` in the Zoom plugin of Anthropic's knowledge-work-plugins repository.

`tsp:write` covers four APIs: "Add a user's TSP account", "Update a TSP account", "Delete a user's TSP account" and "Set global dial-in URL for a TSP user". `tsp:write:admin` covers those four plus "Update an account's TSP information", so it fits her script. `tsp:master` is described as "View and manage sub account's TSP account info" and covers all eight TSP APIs: those five write calls, plus listing a user's TSP accounts, getting a user's TSP account and getting an account's TSP information.